Workflows where "probably right" isn't good enough are the stated target of one financial plugin for Claude, in the words of its marketplace listing. The intended users are financial analysts, with buy-side analysts, equity researchers and asset managers named as examples. For them the listing describes verified figures on public companies, each traced to its document, page and line item. The plugin is Kepler.